**Skipped steps behind an occasional wrong figure**

"Reply with just the total" is the kind of request that Claude Opus 5.6 now and then gets wrong at `low` or `medium` effort. The cause is skipped calculation steps. Having the model do the arithmetic first, in its thinking or through a tool, cut these errors significantly in Anthropic's testing while adding very few output tokens. This system prompt line asks for that:

```text
Before you give a number, work the calculation out step by step, in your thinking or with a tool, even when the user asks for the number only.
```